Breaking a big ask into a phased spec is one of several jobs covered by a single skill in Anthropic's product-management plugin. Others include giving structure to a vague idea or user request, setting out a feature's goals and non-goals to fix its scope, and defining success metrics along with acceptance criteria. The skill described for all of these uses is write-spec, found in the anthropics/knowledge-work-plugins repository.